A genealogy site's family-tree agents go through a proxy that speaks Google's raw-predict style of request. Hoping to show long answers progressively, the developer is about to rewrite the proxy address so that it ends in `:streamRawPredict`.

The address should stay as it is. On a self-hosted Claude Managed Agents server with `inference.provider: gateway` and `inference.gateway.format: vertex-raw-predict`, `inference.gateway.url` must end in `/{model}:rawPredict`. The `{model}` placeholder marks where the model ID goes.

Streaming is a separate switch, `inference.gateway.streaming`, and it is `false` by default for this format. When it is on, the server sends the streamed call to the same URL with `:streamRawPredict` in place of `:rawPredict`, so the configured URL keeps `:rawPredict`.

```yaml
inference:
  provider: gateway
  gateway:
    format: vertex-raw-predict
    url: "https://proxy.example.com/models/{model}:rawPredict"
    streaming: true
```

The required `inference.gateway.model_map` and `inference.credentials.supplier` are omitted from this excerpt.